**Recovering from a stuck agent or stale session**

An agent that appears stuck can be handled in two ways. Running `make reset` clears everything, while `make stop-session SESSION_ID=xxx` stops the current session. The second option needs the session's ID, which is found by checking the SSM parameter `/claude-code/session-id`. Both remedies are given in CLAUDE.md of `riv2025-long-horizon-coding-agent-demo`, the autonomous coding agent repository that Anthropic built for the AWS re:Invent 2025 demo and no longer maintains.